**Q: I'm new to AI app builders. What is Spring.new, and how is Claude involved?**

Spring.new is a platform where business teams build custom applications by writing natural language prompts, meaning plain descriptions of what they want. No coding expertise is required. The platform uses Anthropic's Claude, which it runs on Google Cloud's Vertex AI. Anthropic's customer story about the company says the goal is to eliminate traditional development bottlenecks, so that anyone can build sophisticated applications. That story lists Spring.new as a small company located in North America, with the Claude Platform as the product it uses.